**Who runs the service, who holds the data, who answers model requests?**

Three questions describe one deployment option for Claude agents. The organization runs the service, all of it and not only the sandboxes. The organization also holds the data, because agents, sessions, and session history are stored on its infrastructure. A provider answers the model requests that the server sends: Anthropic by default, or another that the organization picks. Anthropic launched this option on November 12, 2026, as self-hosted Claude Managed Agents.